**Which Claude Team seat type gives Claude Code access or more usage**

A member of a Claude Team plan who needs Claude Code does not need the higher seat type to get it: Claude Code access comes with the Standard seat, along with base features and usage limits. Someone who needs higher usage limits on top of all that belongs on the other of the plan's two seat types, which is called Premium.